A startup's only marketer spends a morning having Claude build a full pitch deck, then notices she has used more of her plan's allowance than a morning of chatting usually takes. She asks whether visual work is counted separately.

It is counted with everything else. Under Anthropic's plans, artifacts, which include work made with Claude Design, Claude Slides, and Claude Docs, count toward a plan's usage limits like the rest of a person's work with Claude. Size matters too: larger requests, such as a full deck or a full design, use more of the limit than a typical message does. That explains her morning. Anthropic directs people to the Help Center for current details on usage limits.